A wine importer's developer wants to filter out small private chats among buyers before pushing Claude settings to the sales channels. She compares the JSON of a chat with that of a channel, and then their Slack IDs, and finds nothing to filter on.

There is nothing to find in advance. The Claude Tag API (beta, Claude Enterprise organizations only) has no field that marks a group direct message, and its Slack ID has the same form as a channel's. Once Claude is used in one, it is set up like a channel: it has an ID, appears in lists and can be read.

What identifies it is the error message of a rejected change. Her script should catch the `400`, read the message and record the conversation as one to skip. Nor can the API bring a new one in: a setup request for a group direct message that isn't set up returns `400`.